Anthropic's data use terms (https://www.anthropic.com/legal) govern calls to Claude made through Microsoft Foundry. They are one of two sets of terms involved, because Microsoft's terms also apply to your use of Foundry. The pairing holds for both of Foundry's hosting options, which are named Hosted on Azure and Hosted on Anthropic.